**User profile stability**

The user profile assigned to an end customer (one of your own customers) shouldn't change while you offer Enterprise Frontier Safeguards (EFS) with Claude. Treat the assignment as lasting. A change is tolerated when you need one, but within a firm limit: don't change that customer's user profile more than once in any 30-day period.